An ordinary `create` call in the Anthropic Java SDK hands back a typed `Message`. Sometimes the HTTP side of the Claude API response is what a developer is after: its headers, its status code or its raw body. Those become available when the call returns an `HttpResponseFor<Message>` instead, and one extra method placed ahead of the HTTP method call produces it: `withRawResponse()`.

```java
// typed result
Message message = client.messages().create(params);

// result with HTTP details
HttpResponseFor<Message> response = client.messages().withRawResponse().create(params);
```